**People on my team keep saying Claude Code is "watching" their pull request. What is a watch, and do its commits come from a bot account?**

A watch is Claude's ongoing work on your pull request. It begins in one of two ways: after the review that the `/ship` command runs, or when you type `/steward`. The watch runs inside your own Claude Code session, so the Claude Code prompt is where you check on it and where you stop it, for example with `/ship stop`.

As for the account, Claude uses your sign-ins during a watch. What it does on the pull request therefore appears under your name.